**The computer toolset class and its 17 tools**

The computer toolset, a beta class in the Python and TypeScript SDKs, runs the computer use tool. That tool is made up of 17 tools, through which Claude receives screenshots of a desktop and uses the mouse and keyboard. The developer supplies the desktop and the driver that operates it, since the SDK includes neither. Calls belonging to this toolset carry the `toolset_name` value `computer`, which the tool runner uses to send them to the matching instance.